Mei slices a gardening club's newsletters into equal-length pieces for a question-answering bot. She notices that a heading often lands half in one piece and half in the next, so neither piece makes clear what it is about.

The fix is an overlap strategy. Her equal-length cutting is size-based chunking, one way to prepare documents for RAG (Retrieval Augmented Generation), and losing context at the edges is one of its known weaknesses. The Claude Academy course "Claude with Amazon Bedrock" addresses it by having each chunk include some characters from its neighboring chunks, so important information isn't lost at chunk boundaries.

In the course's Python function `chunk_by_char(text, chunk_size=150, chunk_overlap=20)`, the `chunk_overlap` parameter sets this amount. Overlap does create some duplicated text, but that trade-off is usually worth it for the better context each chunk receives.